**Our forward proxy wants a username and password. What's the recommended way to handle that for the tunnel stack?**

Prefer a rule on the forward proxy that lets the stack through without credentials. That is the recommended approach for a Claude Enterprise MCP tunnel deployed with Docker Compose.

While you're preparing the address, three more rules apply. The value of `HTTPS_PROXY`, which goes to the setup component and the tunnel client, must start with `http://`:

```yaml
HTTPS_PROXY: http://proxy.example.corp:3128
```

Leave `HTTP_PROXY` unset. You can also do without `NO_PROXY`, because the only connections that use the forward proxy are the ones to Anthropic. All of this applies only when your network has a forward proxy.